An `org_compliance_api_settings_updated` activity marks a change to the Compliance API setting in Claude Console, whether the API was turned off or back on. It appears in the Activity Feed, the Compliance API's record of organization activity, and shows who changed the setting and when. This activity is an exception to normal recording: the disable is logged even though other activity is not recorded while the Compliance API is off. Access Transparency events are an exception as well.